A monthly cap of $750.00 for a single member of a USD-billed Claude Enterprise organization is expressed as the string `"75000"`, since the Spend Limits API counts in cents. The response shown here confirms such an override. It is the `spend_limit` object returned by the Python SDK beta call `client.beta.organization.spend_limits.set(scope={"type": "user", "user_id": "user_01AbCdEfGh"}, amount="75000")`, made with an Enterprise Admin API key that has `write:spend_limits`.

```json
{
  "type": "spend_limit",
  "id": "spl_01RsTuVwXyZaBcDeFgHiJk",
  "created_at": "2026-05-11T10:02:44Z",
  "updated_at": "2026-05-11T10:02:44Z",
  "scope": { "type": "user", "user_id": "user_01AbCdEfGh" },
  "amount": "75000",
  "currency": "USD",
  "period": "monthly"
}
```